**Q: I'm new to administering Claude Desktop on 3P. Our marketing folks are tired of repeating brand colors and fonts for every deck. Is there a setting that helps?**

There is: `artifactsDesignSystemsEnabled`, labeled "Allow design systems" in the app. It is a boolean managed-configuration key available since version 19.9903.0. With it on, users can capture colors, fonts, and components once as a design system, and Claude applies them to new decks and designs.

The key does nothing by itself. Artifacts (`artifactsEnabled`) has to be on, together with Design (`artifactsDesignEnabled`), Slides (`artifactsSlidesEnabled`), or both. For a team that only makes decks:

```json
{
  "artifactsEnabled": true,
  "artifactsSlidesEnabled": true,
  "artifactsDesignSystemsEnabled": true
}
```